**Sorting a release pipeline's calls by limit**

Consider a pipeline in a Claude Enterprise organization that validates a marketplace, looks up a plugin, uploads a version, and promotes it. The validation and the lookup fall under the Plugins API's read limit, which covers marketplace validation plus every `GET` endpoint. The upload and the promotion fall under the write limit. Creating a plugin, deleting, updating a marketplace, and setting or removing an installation setting are writes too.